An application that writes its own recap and retains the latest exchanges can keep those exchanges usable on Claude Opus 5.5 or another model with preserved thinking by editing them before sending. The reasoning inside them would fail the Claude API's prefix check (the match between returned thinking and its conversation), so it is taken out and the remaining blocks are left intact. The trade-off is that the model no longer sees that reasoning and may spend more output tokens. Two block types must be deleted for this to work: `thinking` and `redacted_thinking`.